A plugin author who wants instructions to reach claude.ai chat, Cowork, and Claude Code alike can ship them as skills, written in `skills/<name>/SKILL.md`, or as commands, written in `commands/*.md`, since both component types load everywhere. Invocation of a command depends on the surface. Typing `/plugin-name:command` runs it in a Cowork task. In a chat conversation the same file arrives as a skill, and Claude uses it when it suits the request.